IPv6 entries in `egress.gateway.internalCIDRs` are refused by the Kubernetes chart when self-hosted Claude Managed Agents is upgraded from 0.17.0 or earlier, so delete them from your values. A connectivity check goes with that edit. Confirm that the egress gateway reaches three destinations without that list: the Kubernetes API, DNS, and your server.